# Lab exercise: break the prompt cache on purpose

This Python exercise uses cache diagnostics on the Claude API with `claude-opus-5-6`. The feature compares each request with the one whose response `id` you supply and names the first difference.

```python
import anthropic

client = anthropic.Anthropic()
SYSTEM = "You are an AI assistant analyzing a large document. <document>...</document>"

messages = []
prev_id = None

for question in ["List the parties.", "List the deadlines.", "List the fees."]:
    messages.append({"role": "user", "content": question})
    response = client.beta.messages.create(
        model="claude-opus-5-6",
        max_tokens=1024,
        cache_control={"type": "ephemeral"},
        system=SYSTEM,
        messages=messages,
        diagnostics={"previous_message_id": prev_id},
    )
    if (
        response.diagnostics is not None
        and response.diagnostics.cache_miss_reason is not None
    ):
        print(response.diagnostics.cache_miss_reason.type)
    messages.append({"role": "assistant", "content": response.content})
    prev_id = response.id
```

**Step 1: follow `prev_id`.** It starts as `None`, which is sent as `null` and opts the first request in. The last line of the loop hands each response's `id` to the following turn.

**Step 2: explain the silence.** The first turn prints nothing because `diagnostics` is `null` when there is no earlier message to compare. On later turns, `null` means that nothing diverged before the last cache breakpoint. Omitting the `diagnostics` argument also yields `null`, so check that the argument is still there.

**Step 3: introduce a fault.** Interpolate the current time into the `system` value inside the loop. From the second turn on, a completed comparison reports `system_changed`, meaning the `system` parameter differs. A request ID or any other per-request value has the same effect.

**Step 4: repair it.** Restore `SYSTEM` as a byte-stable constant and place the time in the `user` message that you are about to send.